Routine and hard search tasks gave opposite answers when Anthropic tested a frontier Claude model delegating to cheaper workers. The routine work came in at around half the average cost, with an even larger reduction on the most expensive tasks. Once the harder full set was used, the advantage flipped. For search, then, the evidence supports the orchestrator as tail insurance on routine work only.